Standing in a store and bouncing between sections of a person-by-person list makes it hard to see what to pick up there. A list grouped by store type fixes this, because all purchases from one stop, such as Target, a sporting goods store or a pet store, sit together. Before heading out, a shopper who built a gift list with Claude can simply ask Claude to re-sort it by store type instead of by person.